**How do I make plan mode and accept-edits mode look more distinct in Claude Code? And are the other indicators themeable?**

Each has a color token that you can set in the `overrides` object of a custom theme file in `~/.claude/themes/`. Plan mode's accent and plan messages use `planMode`, while the accent for accept-edits mode uses `autoAccept`. Three more tokens cover indicators: `ide` for the IDE connection, `fastMode` for fast mode, and `effortUltra` for the `ultracode` tag that appears on the input box border while ultracode is on.

```json
{
  "base": "dark",
  "overrides": {
    "planMode": "#38bdf8",
    "autoAccept": "#f97316"
  }
}
```

Despite its name, `autoAccept` is not the token for the auto mode indicator, which takes its color from `warning`.